**No per-channel responder allowlist in Claude Tag**

A per-channel responder allowlist, meaning a list of people allowed to invoke Claude in one Slack channel, doesn't exist in Claude Tag. The restriction toggle governs who can invoke Claude across the whole workspace and can't be narrowed to named people for a single channel. That toggle is labeled **Restrict to roles with Claude Tag access** on the Enterprise plan and **Restrict to your organization** on the Team plan.